"Where do the minutes go?" asks the product lead of a patent-search tool whose agent jobs feel slow. The developer's stopwatch code measures only the whole job, so waiting on the model, grading and everything else blur together.

The `span.*` events in Claude Managed Agents mark the boundaries. `span.model_request_start` signals that model inference started, and `span.model_request_end` signals that it completed. In outcome-oriented sessions, which begin a rubric-graded iterate loop through `user.define_outcome`, the grader's progress is reported by `span.outcome_evaluation_start`, `span.outcome_evaluation_ongoing` and `span.outcome_evaluation_end`. Persisted events carry an ISO 8601 `processed_at` value, set when the event finishes processing, which places each marker on a timeline.

A filter on the `span.` prefix misses one marker of interest in long jobs. Compaction of the conversation context is reported separately, as `agent.thread_context_compacted`.